**Q: I assumed Claude's schema-following mode only works on flat objects, so I've been squashing everything into top-level strings. Is that necessary?**

It isn't. With Claude structured outputs, which make the response follow a JSON schema you send, the Pydantic model passed as `output_format` in the Anthropic Python SDK can contain other `BaseModel` classes. A nested model can be the type of a field or the item type of a list. Below, `data` holds a `Payload` and `metadata` holds a `Metadata`, while `errors` is a list of `APIError` objects. You pass just the outer class, as `output_format=APIResponse`, to `client.messages.parse()`.

```python
from pydantic import BaseModel


class Payload(BaseModel):
    message: str


class APIError(BaseModel):
    code: str
    detail: str


class Metadata(BaseModel):
    request_id: str


class APIResponse(BaseModel):
    status: str
    data: Payload
    errors: list[APIError] | None = None
    metadata: Metadata
```